**Why a skill's length matters**

The system prompt, the conversation history, other skills' metadata and the user's actual request all occupy Claude's context window, and any skill has to share that window with them. Because the space is shared, Anthropic's guide to writing skills in its financial-services repository, skill-creator, treats the context window as a public good. The guide files this idea under the core principle it names "Concise is Key."